A wealth adviser follows companies in groups that he monitors over time, and he thinks about his work list by list. He wants to know whether Claude can be connected to a financial data service with tools for lists of that kind and for the members of each one.

Such a list is called a watchlist, and the Aiera plugin in the Claude marketplace has two tools for them:

```
get_available_watchlists
get_watchlist_constituents
```

The first is named for the watchlists that are available, and the second for a watchlist's constituents, that is, its members. The pair follows the same naming pattern as the plugin's index tools, `get_available_indexes` and `get_index_constituents`. Both watchlist tools are part of the plugin's access to Aiera's financial data APIs, which also includes live events, filings and company publications.